**`claude plugin` without keyboard input and server-managed settings**

A `claude plugin` command that prints to a terminal but can't read the keyboard doesn't apply delivered settings needing approval, provided Claude Code isn't waiting for the settings fetch at startup. With cached settings it uses the last-approved ones. Without them, a command changing plugins or marketplaces stops with an error. The approval dialog appears when `claude` next runs in a terminal. Keyboard input is unavailable when input is piped or redirected on Windows, or on macOS and Linux when `/dev/tty` also can't be opened. Piping or redirecting output too makes it a non-interactive run.